Code that sets a rubric-graded goal on a Claude Managed Agents (beta) session and then sends a `user.message` saying "start now" has one event too many. The agent already has its task, because the goal's `description` states it, and it already started when the goal arrived. Drop the extra message. Keep a message only when the goal is phrased so generally that it lacks input the agent needs, as with a bug fix that depends on a bug report. Otherwise the `user.define_outcome` event alone starts the work.